Routines in Claude Tag are scheduled jobs, and they reach GitHub through the connection that interactive work already uses. That connection is the link an organization makes once between its Claude organization and GitHub, which lets Claude act as the Claude GitHub App. Because routines share it, an admin has no separate GitHub setup to complete before a scheduled job can work on a repository.